**Circuit breaker tripped** shows when the Claude Enterprise Inference hooks breaker, which stops enforcement after sustained failures attributable to your AI security server, last tripped. The field can be empty even while **Failures per minute** is high. That failure metric counts everything, network and DNS errors included, and those errors never trip the breaker, so a large value there isn't evidence of a trip.